Imagine a scheduled Go service that starts a Claude Managed Agents session at a time when the whole team is offline. The agent uses the `auto` permission policy, available from Go SDK 1.72.0, so one of its tool calls may stop and wait for approval. With nobody present to review it, the service should respond `deny`. Approving paused calls wholesale with `allow` is something to never do.